Who attended a Zoom meeting, when they joined and when they left can be read from six fields in a `participants` array: `id`, `name`, `user_email`, `join_time`, `leave_time` and `duration`. The Reports reference in the Zoom plugin for Claude, a partner-built plugin in anthropics/knowledge-work-plugins, illustrates them with sample data, such as a `join_time` of `"2024-01-15T10:00:00Z"`, a `leave_time` of `"2024-01-15T11:00:00Z"` and a `duration` of 3600. The example is the response of the Meeting Participants Report, `GET /report/meetings/{meetingId}/participants`.